Picture a coding agent that has opened dozens of files through tool calls. The file contents it read many steps ago have already been processed by Claude, yet they still sit in the conversation history. Search results age the same way. For agent loops this dependent on tools, the context editing strategy that fits best is tool result clearing, `clear_tool_uses_20250919`, part of the Claude API's context editing beta.